What documentation is required, and by when it must be submitted, are the two details unique to a pend letter. The submission date, formatted MM/DD/YYYY, is inserted through `[RESPONSE_DEADLINE]`, and the formatted list of needed documentation is inserted through `[DOC_REQUESTS]`. Both tokens are pend-only placeholders in the notification letter templates of the Prior Authorization Review skill, a Claude Code skill in the anthropics/healthcare repository.